The pitch-deck skill in Anthropic's financial-services GitHub repository tells Claude to apply production formatting to the body content of a populated pitch deck slide. Typically that means dark text, `#000000` or `#333333`, on a white or light background. Headers and accent areas are treated differently and may use brand colors. The skill also supplies a recognition test: light or white text on a bright colored background in a body area, as opposed to a header, shows that the template's placeholder formatting was inherited rather than replaced.